# Why a resumed SSH session must stay on Amazon Bedrock at every layer

Claude Desktop 6.28899.6 or later can continue a Claude Code session that was saved on a Linux or macOS SSH host. The feature, reached by typing `/resume`, is for Amazon Bedrock, and the device, the host, and the saved session must all use it. Several of its conditions apply this rule to one layer at a time.

The device comes first. Its `inferenceProvider` is `bedrock` or `mantle`, and its `inferenceBedrockBaseUrl` is either unset or Amazon's own Bedrock endpoint. A proxy or gateway address isn't a direct route and hides `/resume`. That rules out identity provider sign-in, which depends on a proxy address.

Next is the host. Where it has Claude Code managed settings, they must hold the session to Amazon Bedrock. One accepted form is an `allowedProviders` list with only `bedrock` and `mantle`:

```json
{ "allowedProviders": ["bedrock", "mantle"] }
```

The other accepted form has no such list and includes this setting:

```json
{ "parentSettingsBehavior": "merge" }
```

A corporate launcher, the program that some organizations use to start Claude Code on a host, is a third layer. It must send requests straight to Amazon Bedrock. If it redirects them to a proxy or gateway, for example through `ANTHROPIC_BEDROCK_BASE_URL`, the resumed session doesn't start.

The launcher must also forward every option and environment variable that it receives, except the credential that it sets itself. Some of those values hold the session to Amazon Bedrock, and stop the engine from using a system prompt or tool definitions recorded in the session file. Claude Desktop can't always detect a launcher that drops them.